**My repo has no `.claude` folder yet and I'm already in the middle of a Claude Code session. If I create the folder and a settings file now, will it be picked up?**

Yes. For the project's `.claude/` folder, Claude Code loads a new settings file even if you create the folder itself during the same session.

That's a special case of a narrower general rule: Claude Code loads a settings file you create mid-session if the folder holding it already existed when the session started. The project's `.claude/` folder is exempt from that condition. Keep in mind that keys Claude Code reads only at session start, such as `model`, still won't change the running session. Run `/status` to see whether the new file is listed as a source.